# Decision guide: when the evidence is thin in a Clinical Trial Forecast run

This guide follows the rules in `clinical-trial-forecast/reference/sources.md`, part of Anthropic's anthropics/life-sciences repository. The Clinical Trial Forecast skill has Claude estimate a registered trial's chance of success, and these rules govern what Claude does when registry data is hard to reach.

**Should registry facts come from web search?**
They should only when three conditions hold together: the run has no registry connector, it has no web fetch, and it may use web search. If a connector or web fetch is allowed, the web-search route does not apply. When it does apply, every item built that way is marked, and the report states that this was done.

**Should a web-search-built trial record say `"found": false`?**
That value is reserved for one case, in which no result shows that the trial exists. If any result confirms the trial, Claude does not write it, even when few fields can be filled.

**What total goes on a group search built from web search?**
A group search is the list of related trials' NCT ids (registry identifiers) gathered for one query. Built from web search, it carries no total, and it is recorded like this, alongside a note saying that the list is incomplete:

```
"source": "web search"
"total": null
```

**Can a fact be included without a citation?**
It cannot. A fact for which Claude has no source to cite is left out. The skill has Claude say what is missing in the `gaps` field and, when a specific paper would settle the point, in `paper_requests`.